**Choosing between the Spend Limits API and usage reporting**

Two jobs are easy to confuse when you manage Claude costs for an organization. One is control: capping what each person can spend. The other is reporting: finding out what was spent and when. They are served by different APIs.

Choose the Spend Limits API for control. It lets an administrator put a spend limit on each Claude Enterprise member, check which level a member's limit is inherited from, and review, approve or deny the requests that members make for a higher limit. If you want usage and cost broken down per user or by time bucket, go to the Analytics APIs or the Usage and Cost Analytics API.

Next, check the kind of organization you have. The Spend Limits API works only for organizations on a Claude Enterprise plan. A Claude Platform (Claude Console) organization cannot use it.

The billing model of the Enterprise plan decides whether any setup remains:

| Enterprise plan type | Usage credits |
| --- | --- |
| Usage-based | No setup needed |
| Seat-based | Must be turned on in claude.ai Organization settings |

On a seat-based plan, the toggle carries one of two labels, **Turn on usage credits** or **Enable extra usage**. When you cannot switch it on yourself, ask the primary owner, an organization owner, or your Anthropic account team.

The last decision concerns credentials. Calls need an Enterprise Admin API key, which the primary owner creates in claude.ai and assigns scopes to. A tool that only reads limits uses `GET` endpoints and needs `read:spend_limits`. A tool that changes limits or resolves requests uses `POST` or `DELETE` endpoints and needs `write:spend_limits`.